**Q: We're conservative about prompt edits. Is the diff from `/claude-api hillclimb` all-or-nothing?**

It isn't, because the final report tags every change applied to your Claude app's codebase with one of two labels. `[REQUIRED]` marks a change that fixes something broken, for example a parameter that errors on the target model. `[TUNE]` marks a judgment call that improved the eval score but that you could reasonably decline.

With those tags you can accept the diff selectively. A cautious team might take the `[REQUIRED]` repairs and then weigh each `[TUNE]` item on its own, using the one-sentence reason that the report gives beside each change. Turning down a `[REQUIRED]` item leaves the broken thing broken, which is why the two kinds are labelled apart.